**Where to park a call until someone allows it**

To stop a tool you built yourself from acting before sign-off, have your client application sit on the incoming call and do nothing with it until it's allowed. That client-side hold is the way to gate a custom tool when Claude Managed Agents runs with async tools, where scripts written by the agent make the calls. The hold covers only that call, so other work in the session can continue. Managed Agents is a beta feature with the header `managed-agents-2026-04-01`.